**Can what I say in the conversation change how `auto` rules on tool calls in Claude Managed Agents? If I state clearly that I want something done, will it always go through?**

It can help, but it is no guarantee. Under the `auto` permission policy the server evaluates each tool call, and it treats session content as material to assess, not as instructions to follow.

Two places count as your intent: text that you post in `user.message` events, and the description of a `user.define_outcome` event. What you write there can lead the server to allow a call that it would otherwise deny. Some calls, however, are evaluated as high-risk regardless of what you have stated, and your client cannot override such a denial.